A finance analyst at a retail chain is told that IT wants monthly usage summaries for each of the twelve teams working with Claude. She needs to know whether the plan adds a line to the budget.

The summaries in question are smart reports, a Claude Enterprise feature that shows the work getting done with Claude, what it costs, and where sessions run into friction. Anthropic announced the beta on September 10, 2026, and said that during the beta each organization can run up to 10 reports a month at no charge.

The allowance is counted per organization and applies during the beta. An admin picks a team for each report, so twelve teams would mean twelve reports, two more than the monthly allowance. To stay within it, she suggests covering ten teams in one month and rotating the others into the next.